Remove worktree is an option of the `/exit` command in Claude Code, Anthropic's agentic coding tool. Version 2.1.286 changed its timing: it runs after Claude Code stops the servers and shells it started in the worktree. The reason for the order is that on Windows those servers and shells could keep the folder from being deleted.